**Keeping an unattended agent from running up costs**

When nobody is watching an agent, nothing in its task tells it that it has spent enough. An agent researching a market may keep fetching more pages, and an agent fixing code may retry an unreliable test all night, and without a ceiling the developer learns the total from the invoice. Claude Managed Agents (beta header `managed-agents-2026-04-01`) addresses this with a ceiling that the platform enforces on a single session, chosen at the moment the session is created. That ceiling is called a session budget.